An engineering manager at a meal-delivery startup sees his on-call developers interrupted all day by error pings and forwarded complaints. He wonders whether sorting this stream is a sensible first job for an AI teammate.

"The Claude Tag guide for startups", published by Anthropic on November 13, 2026, says that triage is usually the first task teams hand to Claude. Claude Tag is used by adding @Claude to a Slack channel. The guide's reason is noise: triage channels carry constant interruptions from Sentry errors, Datadog alerts, customer bug reports and support requests, which makes it difficult to find the signal.

The setup is to put Claude in the triage channel as a first responder. With that in place, the guide says, the first pass is often done before the on-call engineer opens their laptop.